The Bluesky Posts Skills plugin is made by Automations.app and appears in the Claude marketplace under two categories, Marketing and Websites. Its developer tier is Verified. In the marketplace, Verified plugins come from developers whose identity Anthropic has verified, so the tier indicates that Anthropic has verified the identity of Automations.app as the plugin's developer.